**Cloning from an internal git hostname on a Claude Code self-hosted runner**

*We have split-horizon DNS, so the repo URL people use from outside isn't the name our runner hosts should use. Which env var remaps it?*

No environment variable does this; the setting exists only as a flag. Pass `--git-host-rewrite <from>=<to>` to the self-hosted runner, which executes Claude Code cloud sessions on your hosts. Before cloning, the runner rewrites source URLs of the form `https://<from>/...` to `https://<to>/...`.

```bash
claude self-hosted-runner \
  --environment-secret-file /etc/claude/secret \
  --git-host-rewrite git.example.com=git.internal.example.com
```

With that mapping, a source URL starting with `https://git.example.com/` is cloned from `https://git.internal.example.com/`. The flag is unset by default and is repeatable, so add one for each host you need to remap. Self-hosted environments are in public beta on Team and Enterprise plans.